**`user_profile_id` in Create Workspace**

`user_profile_id` is an optional parameter of the Claude API's beta Create Workspace endpoint (`POST /v1/organizations/workspaces`) that attaches a user profile to the Workspace. From then on, every inference request through the Workspace must name this profile, and the API rejects a request that names none or a different one. The profile can't be replaced or removed later. It also can't be deleted until every Workspace that has it is archived.

```json
{
  "name": "Customer A",
  "user_profile_id": "<user profile ID>"
}
```